Ibrahim built his own wrapper that checks ten inboxes in one call. It is now full of awkward cases: three checks fail while seven succeed, each inbox suggests a different wait before the next check, and two entries sometimes share an ID.

The Model Context Protocol Events extension was designed to keep these problems out of the protocol. SEP-3415 (created 2026-10-05, Final) allows one subscription per `events/poll` or `events/stream` request, and so avoids four complexities of batching:

- coalescing heterogeneous `nextPollMs` values
- partial-failure result shapes
- error routing per entry
- duplicate-ID handling

If his mail server supports the opt-in extension, Ibrahim can retire the wrapper and issue a separate `events/poll` for each subscription, each with its own result or error. HTTP/2 multiplexing keeps that cheap, while HTTP/1.1 clients with many subscriptions should coalesce at the transport.